**I've run hiring analytics for years and want to use Gem from Claude. My understanding is that the plugin handles dashboards and widgets as well as metric queries. Correct?**

Correct. The Gem MCP, the connection between Gem recruiting data and Claude that is listed in the Claude marketplace, has eight tools for analytics and reporting. Metrics are served by `get_metrics_catalog` and `query_metrics`, and saved reports by `get_saved_report`. Dashboards have two tools, `get_dashboard` and `save_dashboard`. Widgets have three: `get_widget`, `save_widget` and `delete_widget`. Of the 24 tools in the listing, `delete_widget` is the only one whose name begins with `delete_`. Querying hiring analytics in natural language is one of the uses that Gem's listing names for the plugin.